A woman who runs a small pottery studio plans her class schedules with Claude and has started to wonder whether she could also make and look after a simple booking app from the same conversation, instead of switching between tools.

The Base44 connector addresses this. It is listed in the claude.com marketplace under the tagline "Build and manage Base44 apps", and the listing says it lets users create, edit and manage Base44 apps directly from Claude. Those three verbs cover what she has in mind: making the booking app in the first place, changing it when her classes change, and looking after it over time. To set it up, she would open the Base44 page in the marketplace and use its "Add to Claude" button, which opens in a new tab.